**Questions and answers: how Emergent adopted Claude**

These answers draw on Anthropic's customer case study of Emergent, which builds autonomous coding agents. The case study does not say which Claude model version Emergent used.

**What was going wrong with language models for Emergent?**
Three problems were critical. Models forgot instructions within the same session, and they left code unfinished with comments like "rest remains the same." Most problematically, they consistently failed at correct syntax and parameter ordering, although agents had to execute hundreds of terminal commands.

**How long did the Claude integration take?**
CEO and co-founder Mukund Jha said, "The API integration was straightforward—we had it running in production within two days." After those two days of initial setup, prompts took one week to fully optimize. Restructuring the entire agent architecture around Claude's capabilities took two weeks.

**What did Jha consider the harder part?**
He pointed to trust. The team repeatedly wanted to constrain Claude, add guardrails and limit its capabilities. It then concluded that "Claude performs better with more freedom, not less," and granted Claude full access to virtual machines.

**What changed after that decision?**
According to the case study, projects could successfully complete workflows of 100+ steps, compared with 10-15 steps previously.

**What could the agents build?**
They built full-stack applications, meaning both the frontend and the backend, with separate architectures for each. They handled features like WebSockets, real-time updates and payment processing. When errors occurred, the agents recovered automatically by fixing their own mistakes.